The Plugins API, a beta part of the Claude API, is available to Claude Enterprise organizations only. That restriction covers Get Plugin Marketplace, the endpoint that retrieves a plugin marketplace by ID through `GET /v1/organizations/plugin_marketplaces/{marketplace_id}`. Two groups are explicitly shut out: Claude Platform (Claude Console) organizations, and organizations that have HIPAA readiness enabled.